**Finding which skills take up the most context**

Every turn, Claude Code shows Claude a listing of your skills with their descriptions, and it drops the descriptions of the least-used ones when the listing goes over its cap. You might therefore want to know the listing's total context use and which skills are the biggest contributors. Both answers come from one Claude Code command, `/doctor`.

```text
/doctor
```